**Q: What permissions do I need to request before setting up Claude Models on Google Cloud (Anthropic managed)?**

Ask for three things:

1. Permission to make purchases in Google Cloud Marketplace on your billing account.
2. Permission to enable services on the Google Cloud project.
3. An IAM role that allows you to open the Claude Console, which the fourth and final setup step requires.

For the third item, the offering has three predefined IAM roles: `roles/claude.viewer`, `roles/claude.user` and `roles/claude.admin`. Among them, only `roles/claude.admin`, granted on the project, opens the Claude Console. Holding `roles/claude.user` lets you send messages, but it won't get you through that last step.